**Q: Am I right that the coupon part of the Subbly Ecommerce Toolkit only does simple percent-off codes?**

No, it covers more than that. The `subbly-coupons` component of the Subbly Ecommerce Toolkit plugin, listed in the Claude marketplace, creates, changes and retires Subbly coupons and discount codes. Percent off is one option, and a fixed amount off is another. Its description also names a first box that is free or discounted, free shipping, and free gift products added with an order. It handles limits on who can use a code as well.